**Per-message effort**

Per-message effort is a Claude Messages API feature that sets a new effort level from inside the conversation. It uses a `system` message placed in the `messages` array. Effort is the control over how many tokens Claude spends responding. On models that support the feature, a change made this way keeps the prompt cache, which makes it the method for varying the level during a cached conversation.